**My type checker wants annotations on a synchronous middleware for the Anthropic Python SDK. I went digging for a submodule with the types. Is there one I should use?**

You can import them straight from the top-level `anthropic` package. The three names are `APIRequest` for the outgoing request, `CallNext` for the next handler that forwards it, and `APIResponse` for the return value. The `Any` in the return type comes from Python's `typing` module.

```python
from typing import Any

from anthropic import Anthropic, APIRequest, APIResponse, CallNext


def passthrough(request: APIRequest, call_next: CallNext) -> APIResponse[Any]:
    return call_next(request)


client = Anthropic(middleware=[passthrough])
```

That signature fits the synchronous `Anthropic` client. `AsyncAnthropic` takes only async middleware, which is typed with `AsyncCallNext` and `AsyncAPIResponse`.